# Worked Example: Two Candidate Samples for a Zoom Team Chat Bot

Suppose a team is planning a Zoom Team Chat bot and has narrowed its starting point to two example projects, a full chatbot sample and a multi-language sample. The team consults the sample comparison in the Team Chat skill of the partner-built Zoom plugin, found in Anthropic's knowledge-work-plugins GitHub repository.

The comparison's notes on the two candidates are as follows.

| | Full chatbot sample | Multi-language sample |
|---|---|---|
| Fits when | Slash commands, cards and bot responses are needed together | Parity across runtimes is needed |
| Strength | It shows the end-to-end chat lifecycle | It helps in comparing auth and verification patterns |
| Watch-out | It has more moving parts than a simple receiver | Feature coverage often drifts between languages |

The team's bot must accept slash commands, display cards and send replies, and it will run on a single runtime. Those needs match the full chatbot sample, and the team accepts the extra moving parts. Had the bot needed parity across several runtimes, the multi-language sample would have matched, and the team would have checked each language's feature coverage.

Before committing, the team applies the comparison's five checks. It looks at the OAuth flow type and token handling, then at how webhook signatures are verified. Because cards are a requirement, support for message card rendering gets close attention. The team also records whether persistence is in-memory, file-based or in a database, and whether local development relies on a tunnel, mock events or replay fixtures.